**Q: Apart from links, analytics, domains and webhooks, does the Linkly connector give Claude anything else?**

Three more tools fall outside those four groups: `list_workspaces`, `ping` and `test_authentication`. They complete the tool list of the Linkly connector for Claude, which otherwise covers short links, clicks and analytics, custom domains, and webhooks. Two of the names echo how the connector operates. Linkly, a link-management and analytics platform, has users sign in via OAuth with no API keys to copy or paste, and the connector then works within the user's authenticated Linkly workspace. All three names are written in lowercase, with underscores in `list_workspaces` and `test_authentication`.